Bug reports at a small game studio surface in Slack, and producer Kenji spends his evenings retyping them into Linear. Progress gets discussed in threads too, so the tickets themselves fall out of date.

Claude Tag handles this once the issue tracker is added as a connector, meaning that Claude holds its own credential for the tool. With Linear, Asana or Jira connected, Claude can file tickets and post status updates where the work lives. Read and write is the recommended access for issue tracking, unlike categories such as monitoring, where read is recommended. A read-only key would not do the job, because Claude can never exceed what the key allows. Linear has no service accounts, so Kenji's admin creates a dedicated user seat for Claude and connects a personal access token from that seat.